When legacy code has no tests, the test suites should be built before migration is attempted. The suggested route is to pick out the critical modules, bring in domain experts (a professional services partner is recommended) and write the tests with AI assistance. Analysis of the existing code can reveal its expected behaviors and edge cases, which is how the agentic coding tool Claude Code is said to speed up test creation. This guidance is Anthropic's, given in The Code Modernization Playbook.